The body of `SKILL.md`, meaning everything after the YAML frontmatter, holds the instructions Claude follows when a custom skill loads. It is written as ordinary text. Markdown formatting, the lightweight markup many note-taking apps use, can add headings, lists, and bold, but it is optional, and plain paragraphs work too. Useful content for the body includes step-by-step procedures, examples of inputs and outputs, templates or formatting requirements, and edge cases to handle.